**Does the exact phrasing of a thinking instruction matter?**

*I figured Claude gets the gist however I word it, and that asking for less reasoning only saves time.*

Both assumptions need correcting. Under adaptive thinking on the Claude API, where Claude picks per request whether and how long to think, steering prompts are sensitive to exact words. Replace a phrasing that has no effect with a more direct one. This system prompt line asks plainly for more thinking:

```text
This task involves multistep reasoning. Think carefully before responding.
```

Requesting less has a cost: quality can fall on tasks that need the thinking. On Claude Sonnet 5.6, asking for a direct answer can cause mistakes in multistep calculations. On Claude Fable 5.2, Claude Sonnet 5.5 and Claude Haiku 5.5, prompts don't reliably reduce thinking, and lowering effort is the fix.